A desktop administrator at an architecture firm is asked to bring back a partner's assistant chats, which disappeared after an Office update on Windows. She wants to know whether the attempt is reversible before touching the machine.

Restoring the earlier Claude for M365 store, the folders that hold chat history and uploaded skills, is designed as a swap. An IT administrator runs it on the affected PC, in a PowerShell session signed in as the user. It copies the earlier store and leaves that store's own folders unchanged. The current store's folders are renamed rather than replaced, so the swap can be undone.

She should warn the partner about two effects. The add-in reads one store at a time, so chats created since the update don't appear while the earlier store is in place. Undoing the swap takes the copies out of the add-in, along with anything he created in them.